**Q: I copied a YAML agent example that has `web_fetch` and `web_search` switched on. My agent never needs the internet. Should those stay enabled?**

Set both to false. They are typically shown enabled for a research agent, which needs the web. In a YAML body for `ant beta:agents create` (Managed Agents, beta), the built-in toolset is one `tools:` entry with `type: agent_toolset_20260401`, a `default_config` carrying the permission policy, and a `configs:` list that names individual tools.

An agent without web needs looks like this:

```yaml
tools:
  - type: agent_toolset_20260401
    default_config: {permission_policy: {type: auto}}
    configs:
      - {name: web_fetch, enabled: false}
      - {name: web_search, enabled: false}
```

For a research agent, the two lines become `- {name: web_fetch, enabled: true}` and `- {name: web_search, enabled: true}`. Pass the body to Anthropic's `ant` CLI with a heredoc or a `< file` redirect.